**Deliverables that clients actually open**

An account manager was frustrated that finished reports went unread once they reached the client. PwC partner Ussama Baggili described a change on this front in Anthropic's customer Q&A. Once he started producing decks and HTML deliverables with Claude Code, he said, clients gravitated toward them. They were no longer shelfware, meaning work that is delivered and then left on the shelf, and clients could click through them quickly. Baggili said this shifted his own use of Claude Code: what had started as 100% coding work moved toward non-coding output, which he found was actually more valuable for PwC's clients.